An export job for a genealogy site should copy a family-tree chart from Claude Platform into the user's folder. What lands in the folder is a description of the file instead of the chart. The job requests `GET /v1/files/{file_id}`.

In the Claude Files API, that address is GetFile, and it returns metadata. The contents come from DownloadFile, which uses the same path with `/content` appended:

```http
GET /v1/files/{file_id}/content
anthropic-version: 2026-10-21
x-api-key: <key>
```

Both are `GET` requests, so the suffix alone decides which operation runs. The export job saves the response from the `/content` path and keeps the shorter path for moments when it only needs information about the file. No beta header is required, because the Files API has left beta.